A bookkeeper who serves several small shops wants to rehearse making invoices through Claude before doing it for real. He does not want a practice run to touch anyone's actual customers, and he also wants to know how the connection reaches the billing data.

The BillingMart listing in the Claude marketplace addresses both points. Its MCP server supports sandbox workspaces, which are workspaces for testing without affecting live customers. He can try his requests in one of those first. As for the route to the data, the server uses BillingMart's first-party API, meaning the programming interface that BillingMart itself provides. His plan is to practice in a sandbox workspace and move to a live workspace once he is comfortable with the results.